**A coworker's Node script just says `new AnthropicBedrock()` with nothing in the parentheses. I assumed you always had to pass keys in code, so how is it authenticating?**

Keys don't have to appear in the code. In the Anthropic SDK for AWS Bedrock (`@anthropic-ai/bedrock-sdk`, for TypeScript and JavaScript), creating `new AnthropicBedrock()` with no arguments assumes that AWS credentials are configured in a way the AWS Node SDK recognises. Typically that means one of these:

- a shared `~/.aws/credentials` file
- the `AWS_ACCESS_KEY_ID` and `AWS_SECRET_ACCESS_KEY` environment variables

Your coworker most likely has one of them set up. The exception is a non-Node environment such as Vercel Edge Runtime, where the default AWS credential provider chain isn't available. There you can supply a custom credential resolver through the client's `providerChainResolver` option.